**Running Claude on GitHub without configuring a mode**

A workflow author who wants Claude to handle interactive requests in one workflow and automated jobs in another does not have to set a mode by hand. The choice between tag mode (Interactive Mode) and agent mode (Automation Mode) is made from the context of the workflow. In Claude Code Action this is called automatic mode detection. It appears in the action's Experimental Features documentation, where features are flagged as unstable and not supported for production use, and may change or be removed.